The Runs on menu, which sets where Claude runs in the centered prompt box layout of the Claude Desktop Code tab, can be hidden. To bring it back, open the folder menu and switch away from the environment you selected. For work on your computer or in the cloud, select Open a folder and choose a folder. For an SSH machine or a WSL distribution, select its name under Environments > Other machines.